An IT administrator at a university keeps seeing status 403 from an internal tool that talks to Zoom. He cannot tell whether to change the app's permissions, the staff member's access or the account running the job.

The error name settles it. The authorization-patterns reference in the partner-built Zoom plugin for Claude (`anthropics/knowledge-work-plugins`) lists three common 403 errors:

- `insufficient_scope`: the token is missing a required scope, an OAuth permission such as `recording:read`. The fix is to request additional scopes.
- `forbidden`: the user lacks access to the resource. The fix is to check user permissions.
- `access_denied`: the operation is admin-only. The fix is to use an admin account.

His three options map onto these errors. He requests more scopes for `insufficient_scope`, reviews the staff member's permissions for `forbidden`, and reruns the job from an admin account for `access_denied`.